Reviewing a colleague's test script for a customer-lookup tool server, Pedro Ramos notices that it only ever sends good input. He asks whether it should also try a bad request, and which tools are sensible to call.

The Node/TypeScript SDK v2 guide in Anthropic's mcp-builder skill answers both. A self-check for an MCP server should call the read-only tools with realistic arguments, and it should confirm that one invalid input gets rejected. The rejection has a required form: invalid arguments must return as a tool error that the model can read, and the test verifies this by asserting that `isError` equals `true`.

In the guide's sample, a one-character search query is the invalid case:

```typescript
const invalid = await client.callTool({ name: "example_search_users", arguments: { query: "j" } });
assert.equal(invalid.isError, true, "a one-character query should be rejected");
```

Pedro suggests the same check with an argument that their own schema refuses.